**Q: We're on a Team plan, and a while back I scheduled some shortcuts inside the Claude Chrome extension. A colleague says they're all dead now. Do I have to rebuild them?**

Your colleague is mistaken for your plan. On Team and Enterprise plans, shortcuts (saved prompts) that you already scheduled in the Claude in Chrome extension continue to run. The classic side panel, the older experience as opposed to the side panel that runs as a Claude Cowork session, can also still schedule new ones on those two plans.

Claude's scheduled tasks are the other route. If such a task needs Chrome, create it in Claude Desktop with **Require this computer** turned on; it runs while the computer is awake and Claude Desktop is open.